Five M&A skills are presented as available to a user who finishes setup of Anthropic's corporate-legal plugin with M&A active: diligence extraction, deal team summaries, the material contracts schedule, the closing checklist and post-closing integration. That user also learns to run `/corporate-legal:cold-start-interview --new-deal` when a deal arrives, layering its context over the house approach, and is asked for a request list and prior issues memo if these seed documents were not supplied. Along with a list of active modules and any thin or ambiguous answers, these items form the cold-start-interview skill's closing summary.